**Briefing: the DataHub Cloud plugin for Claude**

DataHub Cloud is a plugin listed in the Claude marketplace on claude.com, at https://claude.com/marketplace/plugins/datahub-cloud. The listing carries an "Add to Claude" link and describes the plugin in one line: "search the catalog, trace lineage, check data quality, and write SQL grounded in real metadata via the DataHub Cloud MCP server."

That description names four kinds of work. Claude can search the DataHub catalog. It can trace lineage, meaning the path that data follows from its origins to the places where it is used. It can check data quality. It can also write SQL grounded in real metadata, where metadata means the descriptive information recorded about the data. The listing names a single channel for this work, the DataHub Cloud MCP server, which is the server through which Claude reaches DataHub Cloud.

Under the heading "What's included," the listing shows an item named `datahub-setup`. Its job concerns the connection itself: it verifies and troubleshoots the link to DataHub Cloud. According to the listing, it confirms three things, namely that the MCP server is reachable, that authentication is working, and that Claude can access the catalog. One occasion that the listing gives for using `datahub-setup` is when a user wants to set up DataHub.